A server crashed while Diego's tool was waiting for a user to say what to do with a newly started VM. His load balancer had pinned that user to the crashed server with a cookie, and all progress on the call disappeared.

SEP-2322, a Model Context Protocol (MCP) proposal named Multi Round-Trip Requests and created 2026-02-03, warns that stateful load balancing is not fault tolerant. If the server instance goes down, all state is lost and the tool call must start over from scratch. That doesn't necessarily matter for ephemeral tools, which accumulate no server-side state. It is an issue for persistent tools like Diego's, which do accumulate state.

Under the proposal, persistent tools use a workflow that leverages Tasks, and they generally require a persistent storage layer already. The SEP is a Final, historical record, and the current MCP specification is authoritative.